Tracing a family tree takes hours of back-and-forth, so the developer of a genealogy assistant lists three things to build: a summarizer for when the conversation grows too long, a way to pay less for resending old turns, and a switch that lets the model reason before answering.

Sessions in Claude Managed Agents already include all three:

- **Context compaction.** When the context approaches its maximum, the API automatically condenses the session history so the interaction continues.
- **Prompt caching.** Repeated historical tokens are cached, which reduces processing time and cost. The price of a cache read differs by model, so no single figure applies.
- **Extended thinking.** It is on by default. The `agent.thinking` events signal progress and carry no thinking content.

The developer can drop those items and work on the research tools.